User intent categories are the classes that describe what a customer wants in a support ticket, for example account management or technical issue. A well-defined list of them is crucial for accurate classification with Claude. Claude's ability to route tickets effectively within a support system is directly proportional to how well-defined that system's categories are.